**`npm` works on the Macs and stalls on the Linux machines**

A game studio blocks direct internet access and uses Claude Desktop on 3P (third-party) on macOS, Windows and Linux. When Claude runs `npm install` in a task, it succeeds for the artists on Macs and fails for the engineers on Linux.

Those commands execute in the sandboxed shell, the isolated environment for commands that the agent (the Claude Code engine) runs in a task. Its proxy behavior depends on the platform:

- **macOS and Windows:** the shell follows the OS proxy settings, including a PAC (proxy auto-configuration) script, which the sandbox evaluates per request itself. On Windows, only the user's own proxy settings count.
- **Linux:** no proxy settings reach the shell, and its commands connect directly.

The Linux commands are attempting the direct connections that the studio's firewall blocks. Changing the OS proxy settings on those machines does not affect the shell.